A graduate student designing an evaluation for a finance assistant wonders what tests would resemble real analyst work. Hebbia's practice is a concrete reference. At Hebbia, an AI platform for institutional finance, applied AI researcher Joe Renner runs each new Claude model against a benchmark made up of a battery of tests that replicate key use cases of finance knowledge workers. One test covers question answering and citation finding over financial documents. A second runs through Hebbia's agent system, equipped with the tools that its chat product uses, on open-ended analysis across multiple sources, the kind a customer actually does. These two tests were described in a claude.com article dated July 13, 2026.